**`data.id` in webhook events (Anthropic Ruby SDK)**

`data.id` in webhook event data was deprecated in version 2.21.0 of the Anthropic Ruby SDK, released on 2026-12-14. In its place, that version added named resource IDs to the event data, meaning fields whose names state which kind of resource they identify. `session_id` is one example of such a field.